**Eight hex digits or sixty-four: hashes of a transparency log key**

Eight lowercase hex digits are enough to match a key with a checkpoint's signature line, but they are not the key's identity. They are the leading 4 bytes of a longer value, the 64-digit SHA-256 of the key's DER `SubjectPublicKeyInfo`. The beta Access Transparency transparency log, read through the Compliance API, names the long value `fingerprint` and the short one `key_hash`. Code that computes the name-dependent Ed25519 key ID of the base signed-note format follows another rule: `key_hash` uses key bytes only and is unchanged by the origin.